An eighth-grade teacher wants to check a whole standard on functions in one short activity, but her past attempts touched every idea and left her unsure what to reteach. Step 3 of Anthropic's `k12-check-for-understanding` skill takes a narrower approach.

The skill scopes the check to one learning component, meaning one of the ideas within a standard. Its reason is that a standard holds several separable ideas, and scoping to one gives more actionable signal. Claude is told to review every learning component returned when it grounded the check in the standard, if those are available, and then to select the most assessable one. Three qualities define that choice. The component is a genuine decision point in student understanding, it is probeable with 1–3 items, and it separates students at different levels of understanding.